Finding an existing sandbox configuration in Claude Managed Agents (beta) depends on whether its ID is already at hand. These configurations are called environments. A Python developer who holds the ID can fetch that single environment directly:

```python
env = client.beta.environments.retrieve(environment.id)
```

One who wants to see which environments exist calls the Python SDK's listing method instead:

```python
environments = client.beta.environments.list()
```